**My CI job runs `claude -p`, and the first turn sometimes behaves as though our plugin isn't there. Is there a way to make it wait?**

There is. In a `-p` or CI run, Claude Code installs marketplaces and plugins in the background, so the first turn can begin before a plugin has arrived. Set the environment variable `CLAUDE_CODE_SYNC_PLUGIN_INSTALL=1` and the run holds its first query until the install is done:

```bash
export CLAUDE_CODE_SYNC_PLUGIN_INSTALL=1
```

If the plugin is still absent, check where its marketplace is declared. An `extraKnownMarketplaces` entry in a repository's `.claude/settings.json` applies only in a trusted folder and is silently ignored elsewhere, whereas the same entry in managed settings is applied at session start.